**Claude waits for code in a session chosen from the resume list**

When Claude holds its reply until its JavaScript finishes in Claude Code's experimental Code Mode, even though you expected background code, check your version and how you opened the session. On versions older than v2.1.328, choosing the session from the resume list can be the cause. You have two routes, both with Code Mode on. One is to exit, update, and repeat your `claude --resume` command, then begin a fresh auto mode session if the waiting persists. The other keeps your version and swaps the flag for `--continue`:

```bash
claude --continue
```